**Q: I've got a handful of Claude Code jobs going in the background and I keep losing track. Is there a dashboard or something?**

There is, and it's called agent view. Run this from your shell:

```bash
claude agents
```

Agent view is a single screen for dispatching new background sessions in Claude Code and managing the ones you already have. It shows which sessions are running, which need your input, and which are done, so you step in only when one of them needs you.

Agent view is in research preview. Its interface and keyboard shortcuts may change as the feature evolves, so a key or layout you learn today could work differently in a later release.